**I've got `skills-ref` installed for checking my Claude custom skill. Where do I run it, and how can I tell whether it passed?**

Run it from the folder that contains the skill directory, pointing at that directory:

```bash
skills-ref validate ./my-skill
```

Success looks like this single line: `Valid skill: ./my-skill`. When the skill fails, the command prints each problem it found instead. Two examples of what it flags are a `name` value in the `SKILL.md` frontmatter that differs from the directory name, and a frontmatter field that isn't defined in the Agent Skills specification, the standard that Claude's skills follow. Correct the listed items and run the command again before uploading.